Kwame, a technical writer, pasted most of his team's handbook into the instructions for a documentation agent, reasoning that extra background can't hurt and that the agent will read only the parts it needs.

That assumption doesn't match how Agent Skills load. A skill's instructions live in a `SKILL.md` file, and once the skill activates, the full body of that file goes into the agent's context window, the text the agent has in view while working. It sits there alongside the conversation history, system context and any other active skills. Every token in the skill therefore competes for the agent's attention with everything else in that window. Kwame should treat the space as a cost: keep what the agent wouldn't know without the skill, such as his team's conventions, and remove handbook passages the agent would handle correctly anyway.